`model` and `actor` work for every organization in Claude's Usage and Cost Analytics API (beta), but other dimensions are tied to an organization type. `api_key_id` is limited to Claude Console organizations and `slack_channel_id` to Claude Enterprise organizations. An inapplicable dimension is normally `null` on all rows, and its filter matches nothing. The exceptions, which return an error when their conditions aren't met, are `rbac_group_id`, `organization_id`, `claude_project_id`, project tags, and chat and session tags.